**How portable is a Claude fallback credit token?**

*I'm sketching a multi-tenant design and assumed the token works anywhere that the request body matches.*

A matching body isn't enough. In the fallback credit beta (`fallback-credit-2026-07-01`), the token that comes with a refusal is tied to the place where that refusal happened. A retry from a different workspace, organization or platform gets a 400 `invalid_request_error` with one of these messages:

```text
fallback_credit_token: does not belong to this workspace
fallback_credit_token: does not belong to this organization
fallback_credit_token: was issued on a different platform
```

Amazon Bedrock and Claude Models on Google Cloud (Google managed) have no workspaces. There, the token is bound to your caller identity, and the organization message ends with `this account`.